A veterinary clinic's appointment-reminder service works on the developer's laptop, and now she has to list what the container needs before it ships. She doesn't want to guess which settings can be skipped.

For Claude Platform on AWS, the Anthropic-operated route to the Claude API through AWS, two settings cannot be skipped, because neither has a default fallback. One is the AWS region, read from `AWS_REGION`. The other is the workspace ID, read from `ANTHROPIC_AWS_WORKSPACE_ID`. Each can arrive through the environment or as a constructor argument. Her service is in PHP, so both forms look like this:

```php
// values passed explicitly
$client = new Anthropic\Aws\Client(awsRegion: '...', workspaceId: '...');

// values taken from the environment
$client = new Anthropic\Aws\Client();
```

If her container definition omits either value and the code doesn't pass it, construction throws and no request is sent.